**How a sandboxed agent could end up acting as your service account**

Giving an agent only one customer's access token limits what it can bill, but a matching JWT would let it go further. If sandbox code acquires a JWT that fits one of your federation rules or your app's client authentication, it could authenticate as one of your service accounts or as the app itself. For Linked billing sandboxes (Claude Platform OAuth, beta), the prevention is a pair of omissions: provide no access to a cloud metadata server, and mount no identity token.